**CMEK is enabled for our org on Claude Platform on AWS. I take it that's the only org-wide switch involved?**

There are three organization-level prerequisites for customer-managed encryption keys (CMEK), and you've confirmed one of them:

- CMEK is turned on for the organization.
- The Compliance API is on.
- Anthropic has approved the organization for Access Transparency.

The second and third matter at attach time. If the Compliance API is off or the Access Transparency approval is missing, Anthropic can decline to attach your AWS KMS key to the workspace. These sit alongside the individual requirements, such as the Admin role in the Claude Console and the right IAM permissions.